**Giving each QuickDesign ad its own caption on Meta**

Several QuickDesign designs can be published to Meta with different text for each ad. The user writes a file such as `ads.json` containing a JSON array, where every entry names a design by `design_id` and sets its `caption`, `headline`, `cta_type` (the call to action) and `target_url`:

```
[{"design_id":1234,"caption":"…","headline":"…","cta_type":"SHOP_NOW","target_url":"…"}, …]
```

The QuickDesign CLI reads this file when its path is passed to `quickdesign meta publish` through the `--designs-json` flag, as in `--designs-json ./ads.json`.